**Q: I'm new to the Claude API. What kinds of apps actually gain from prompt caching?**

Prompt caching lets you store part of a prompt and reuse it on later requests, so it suits work where the same context is sent repeatedly. The Claude Cookbook prompt caching tutorial (August 14, 2024) names three cases where it is especially valuable:

- Large documents or codebases that stay constant across multiple queries
- System prompts with detailed instructions
- Multi-turn conversations

Asking four questions about one long novel, as the tutorial did with `claude-sonnet-4-5`, fits the first and third cases. Repetition matters because the first call with `cache_control` only creates the cache entry, and the speedup comes on subsequent calls that read it.